`organization_id` is an optional query parameter of List Plugin Versions (`GET /v1/organizations/plugins/{plugin_id}/versions`) in the Claude Plugins API, which is available only to Claude Enterprise organizations without HIPAA readiness enabled. A `read:org_audit` or `read:compliance_org_data` key created for all of a parent organization's linked organizations can use it to read a child organization of that parent instead of the organization the key was created in. The value is the child's UUID or its `org_`-prefixed ID. The `read:compliance_org_data` scope is accepted only while the Compliance API is enabled.